**Only main-branch deploys from our GitHub repo should get Claude developer access. What does that rule look like with the Python SDK?**

Create a Workload Identity Federation rule while authenticated with an `org:admin` OAuth token:

```python
client = anthropic.Anthropic()

rule = client.organization.federation.rules.create(
    name="gha-deploy",
    issuer_id="fdis_01ABCDEFabcdef0123456789XY",
    match={
        "subject_prefix": "repo:my-org/my-repo:ref:refs/heads/main",
        "claims": {"repository_owner": "my-org"},
    },
    target={
        "type": "service_account",
        "service_account_id": "svac_01ABCDEFabcdef0123456789XY",
    },
    workspace_id="wrkspc_01JwQvzr7rXLA5AGx3HKfFUJ",
    oauth_scope="workspace:developer",
    token_lifetime_seconds=600,
)
```

The branch restriction lives in `subject_prefix`, whose value names the repository and `refs/heads/main`, while `claims` checks the `repository_owner`. Matching GitHub Actions JWTs mint tokens that act as the service account in `target`, with the `workspace:developer` scope and a 600-second lifetime. `workspace_id` enables the rule in that workspace. Substitute your own issuer, service account, workspace and repository values.